How do you get an end customer's `user_profile_id` into the body when your Amazon Bedrock `bedrock-runtime` SDK is an earlier version? The answer depends on the language. TypeScript's `body` and C#'s `MessageCreateParams.FromRawUnchecked()` swap out the full body, which means restating every field alongside the ID. Rust code calls `.extra_field()`, PHP code sets `extraBodyParams`, and Ruby code passes `request_options: {extra_body: {...}}`. In Java the method is `.putAdditionalBodyProperty()`, in Go it is `option.WithJSONSet()`, and in Python the option is `extra_body`.